**`rollout restart` after MCP tunnel setup passes on Helm**

`kubectl -n mcp-tunnel rollout restart deployment/mcp-tunnel` closes the Helm steps for deploying a corrected domain or ID on a Claude Enterprise MCP tunnel with a setup-issued server certificate. It is needed because the upgrade doesn't always replace the pods. Run it after setup has passed, any rollout has ended, and this listing has no `Terminating` pod:

```bash
kubectl -n mcp-tunnel get pods -l app.kubernetes.io/component=gateway
```

Substitute your install name if it differs. Research preview tunnels require release 3.0.0 or later.